**Email me a sign-in link**

**Email me a sign-in link** is an option on the sign-in page of the Claude for Government web portal. It lets Primary Owners and tenant administrators request a single-use link that signs them in to the portal without single sign-on. The option works whether or not single sign-on is connected. Claude for Government has no local break-glass account (an emergency login) and no stored password, so this link is what those two roles use instead.